# Lookup table: five tool result errors from the Claude Messages API

Every message in this table belongs to a 400 `invalid_request_error` that a request with async tools can return. The API sends it before it calls Claude, and most messages begin with the path of the offending block, such as `messages.2.content.0`. A running result is a `tool_result` with `status: "running"`, and a late result is one sent after a call's first result.

| Message contains | Cause | Fix |
|---|---|---|
| `Input should be 'running', 'completed' or 'failed'` | `status` has some other value. | Use one of those three strings. |
| ``content cannot be empty if `is_error` is true`` | A result with `status: "failed"` or `is_error: true` has missing or empty `content`. | State what failed. |
| ``all content must be type `text` if `is_error` is true`` | Such a failed result includes another block type, such as an image. | Send text alone. |
| `cannot be mixed with other content` | Text, an image or a document sits beside `tool_reference` blocks. | Leave only the `tool_reference` blocks. |
| `was sent after the call ended` | The call had a running result, then a final one, then this one. | Drop this result. |

Two notes complete the table.

A running or late result that has `tool_reference` blocks fails with a different message, ``a `tool_result` that holds a `tool_reference` block``. A tool that can return those blocks should get one final result once it has finished, with nothing else inside.

Placement is checked too. `` `tool_use` ids were found without `tool_result` blocks immediately after `` appears when a call, the wait call included, has no answer in the very next message or has other content ahead of its result.